`.credentials(...)` on the client builder of the Anthropic Rust SDK (beta) accepts an async function whose job is to fetch an access token. It exists for applications that send their own tokens, for example to a gateway behind a company's sign-in. The client keeps the fetched token in a cache. It refreshes the token at two moments: ahead of the token's expiry, and after receiving a 401 response.